**Worked example: a slide for an interior designer in Desert Rose**

Suppose an interior designer is preparing a presentation and wants to follow Desert Rose, a theme defined in the theme-factory skill of Anthropic's anthropics/skills GitHub repository. Interior design is one of five uses that the theme file names as its best fit. The other four are fashion presentations, beauty brands, wedding planning and boutique businesses. The slide in this example has a background, a heading and a paragraph of text.

**Step 1: the background.** Desert Rose assigns Sand, hex code `#e8d5c4`, to "Warm neutral backgrounds". The designer fills the slide with Sand.

**Step 2: contrast.** The theme gives Deep Burgundy, hex code `#5d2e46`, the role "Rich dark contrast". The designer wants the heading to stand out from the Sand background and chooses Deep Burgundy for it. Using it on the heading is the designer's own decision, since the theme states the color's role and does not tie it to a particular slide element.

**Step 3: the fonts.** Here the theme is explicit about which element gets what. The heading goes in FreeSans Bold, the font Desert Rose specifies for headers. The paragraph beneath it goes in FreeSans, the font specified for body text.

The finished slide has a Sand (`#e8d5c4`) background, a FreeSans Bold heading in Deep Burgundy (`#5d2e46`) and a paragraph in FreeSans. A wedding planner or boutique owner could follow the same three steps.